Claude Platform on AWS offers the Claude API on Anthropic-managed infrastructure accessed through AWS, with AWS billing and IAM authentication. On May 29, 2026, it gained three Claude Managed Agents features: webhooks, multiagent orchestration, and self-hosted sandboxes. The release came with new IAM actions and a managed policy named `AnthropicSelfHostedEnvironmentAccess`.